The Neon connector for Claude handles database migrations in two stages, according to its Claude marketplace listing. A migration is first applied on a temporary branch, and it is committed afterwards. The connector's tool list includes `complete_database_migration`. As with its other operations, the migration is requested through natural language commands in Claude, and Neon's listing tells users to review and authorize actions before execution.